A backend developer at a tutoring company syncs lesson data from Zoom every night, and the job keeps running at full speed until Zoom rejects it with HTTP 429. She wants it to ease off before that happens.

The rate-limiting strategy guide in the rest-api skill of the partner-built Zoom plugin, kept in Anthropic's knowledge-work-plugins GitHub repository, calls this Strategy 2, "Proactive Throttling": monitor the remaining quota and slow down before hitting limits. Zoom's response headers report the quota, so the guide's `throttledRequest(url, options)` example reads three of them after each call:

```javascript
const remaining = parseInt(response.headers.get('X-RateLimit-Remaining') || '999');
const limit = parseInt(response.headers.get('X-RateLimit-Limit') || '999');
const category = response.headers.get('X-RateLimit-Category');
```

`X-RateLimit-Remaining` is the number of requests left, `X-RateLimit-Limit` is the maximum for the current window, and `X-RateLimit-Category` names the request class, such as `Light` or `Heavy`. Throttling starts when `remaining < limit * 0.1`, meaning fewer than 10% of requests remain.